"Flag anything that surprises you" is a line that a user can add to a data-charting prompt in the Claude app, on web or desktop at claude.ai. With it, Claude returns interpretation alongside the chart it builds from an uploaded CSV: which cells of the correlation matrix deserve attention and which cut against the expected story. If the line is left out, the user gets the matrix and does the reading alone. The flagged patterns are a starting point and should be checked.